Priya administers Claude Code for a logistics company. Going through stored OpenTelemetry logs, she wants to tell refusals caused by rules her team pushed centrally from refusals caused by rules that developers wrote themselves.

The `category` attribute of the `claude_code.safety_event` event separates them. `"managed_policy"` means a deny or ask rule from managed settings, and `"permission_rule"` means a deny or ask permission rule outside managed settings. Both put their detail in `rule_source`, the settings source of the rule. When a managed deny rule refuses a Bash command, the record includes:

```json
{
  "category": "managed_policy",
  "decision": "reject",
  "rule_source": "policySettings"
}
```

Only Claude Code v2.1.307 through v2.1.311 send this event, and a session on those versions stops at its next feature-flag refresh unless it doesn't fetch feature flags. From v2.1.312 it isn't sent, so Priya uses the `tool_decision` event for refused calls.